**Q: I left the client ID empty on our GitHub connector entry in Claude Desktop on 3P, mostly because I haven't created an OAuth app yet. What will my users see when they hit Connect, and how much can Claude touch?**

When a GitHub entry in `managedMcpServers` has no `clientId`, pressing **Connect** asks the person whether Claude may use their GitHub CLI (`gh`) sign-in. If they agree, Claude receives all of the access that sign-in has.

The limits come from three settings on the entry: `toolsets` (which groups of GitHub tools are enabled), `readOnly` (whether write tools exist at all) and `toolPolicy` (the rules for approving tools). You cannot narrow the access with `scope` in this mode, because `scope` needs a `clientId`. Older versions of Claude Desktop on 3P drop an entry without `clientId`, so update them before relying on this.